**Recipe: pointing a Python experiment at Claude Haiku 4.5 with a Bedrock bearer token**

**Problem.** A Python experiment should call Claude Haiku 4.5 through Claude in Amazon Bedrock (the Messages API on `bedrock-mantle`), and a companion tool that sends plain HTTP has no way to sign requests with AWS credentials.

**Is a token justified?** For the companion tool, yes. A bearer token, or Amazon Bedrock API key in AWS's vocabulary, lets a caller reach the endpoint unsigned, and it is intended for software that can't sign. Wherever signing is possible, AWS recommends temporary AWS credentials, so use the token knowing that it is the fallback.

**Is the model available?** Amazon Bedrock defines access criteria separately for each Claude model. Claude Haiku 4.5 is open to all Amazon Bedrock customers, as are Claude Fable 5.1, Claude Fable 5, Claude Opus 4.8, Claude Opus 4.7 and Claude Sonnet 5. Criteria for any other model are listed under Amazon Bedrock model access in the AWS console.

**Python SDK.** Install the Bedrock package and put the token in the environment:

```bash
pip install -U "anthropic[bedrock]"
export AWS_BEARER_TOKEN_BEDROCK="<token>"
```

**HTTP tool.** Direct requests carry the token in a header, and two forms are accepted. One is:

```
Authorization: Bearer <token>
```

The other places the token in `x-api-key`. The token replaces the signature, so drop the signing parts from such requests. These include the `x-amz-security-token` header and, for anyone testing with cURL, the `--aws-sigv4` and `-u` options.